Adspirer Social Ads, a Claude plugin for Meta and TikTok advertising, has a reporting and analysis side described in its marketplace listing. The listing says it reports on spend, ROAS (return on ad spend), CPA (cost per acquisition) and CTR (click-through rate). It also says the plugin can catch creative fatigue, analyze audiences and placements, find wasted spend, research competitor ads, and read lead-form submissions.